Two questions are waiting for Ingrid, who packs parcels for her family's tea business. She needs to know what has come in lately, and a buyer has written about one particular purchase. The shop sells through Squarespace.

The Squarespace plugin for Claude lets people already selling on Squarespace see their latest orders from within Claude. It lists two tools for orders: `squarespace_query_orders` and `squarespace_get_order`. As the names show, one queries orders and the other gets an order.

Ingrid can ask Claude to show the latest orders and then ask about the one the buyer mentioned. The same conversation can go on to the plugin's other store tasks, which are adding and updating products and keeping customer contacts up to date.